It is Thursday afternoon, and Kwame, a release manager for a logistics platform, has to tell his director whether version work scheduled for tomorrow can go out. He would like the answer to rest on test results in Qase and not on the mood of the room.

The Quality Supervisor plugin in the Claude marketplace includes `assessing-release-readiness` for this decision. Its listing says it produces an evidence-backed go / no-go assessment for a Qase release scope. The scope is the body of testing being judged, and it can take one of three forms: a milestone, a test plan, or a set of runs. The listing says to use the component when the user asks whether they are ready to ship, release, or cut a version. Kwame's team tracks the release as a milestone, so he names that milestone and asks Claude whether they are ready to ship.